`putHeader` on the `AnthropicOkHttpClient` builder lets a Java SDK v3 client send a gateway token and an API key for the Claude API behind that gateway. Set both headers yourself:

```java
AnthropicClient client = AnthropicOkHttpClient.builder()
    .putHeader("Authorization", "Bearer " + gatewayToken)
    .putHeader("X-Api-Key", apiKey)
    .build();
```

Have the gateway strip its `Authorization` header before it forwards the request, since the Claude API expects one credential for each request.